**Reverted to the old CA, so the new one is irrelevant to our Claude Enterprise MCP tunnel leak check. Yes?**

Not necessarily. Ask whether any proxy, counting those on added hosts, might still serve a certificate from the new certificate authority (CA). If one might, the new CA's fingerprint belongs on the list of expected CAs that the engineer hands to the Owner, who compares it with **Certificates** on the tunnel's page. The list matters because requests fail immediately on any install still using a CA that gets revoked. If a running proxy might still serve the new CA and you have no record of its fingerprint, the Owner revokes no certificate on the tunnel and contacts your Anthropic account team.